**Winner and loser side by side in skill-creator's analysis.json**

In the skill-creator plugin from anthropics/claude-plugins-official, the post-hoc analyzer writes `analysis.json` about a comparison between two skills. Several parts of the file describe the winning skill and the losing skill in parallel. The values below come from the sample in skill-creator's JSON schema reference.

| Aspect | Winner | Loser |
|---|---|---|
| Qualities | `winner_strengths` | `loser_weaknesses` |
| Instruction score | 9 | 6 |
| Execution pattern | "Read skill -> Followed 5-step process -> Used validation script" | "Read skill -> Unclear on approach -> Tried 3 different methods" |

**Qualities.** Both `winner_strengths` and `loser_weaknesses` are lists of strings. The sample credits the winner with "Clear step-by-step instructions for handling multi-page documents" and "Included validation script that caught formatting errors". It faults the loser for a vague instruction, 'process the document appropriately', which led to inconsistent behavior, and for having no validation script, so that the agent had to improvise.

**Instruction following.** The `instruction_following` object has one entry named `winner` and another named `loser`. Each contains a numeric `score` and a list of `issues`. Even the winning side has an issue in the sample: "Minor: skipped optional logging step". The losing side has two, "Did not use the skill's formatting template" and "Invented own approach instead of following step 3".

**Execution.** The `transcript_insights` object condenses each run into one string. Its fields are `winner_execution_pattern` and `loser_execution_pattern`, and the sample writes each as a chain of steps joined by arrows. Both chains begin with reading the skill. The winning run then followed a process and validated its work, while the losing run was unclear on the approach and tried several methods.